An engineer at a ticket-resale site halts her price-update agent and wants to post "stopped" in the incident channel. The reply from the server, though, says something slightly different from what she expected.

A pause request on a self-hosted Claude Managed Agents server returns the agent along with a `status` object, shortened here:

```json
{
  "id": "agent_local_011CYm1BLqPXpQRk5khsSXrs",
  "type": "agent",
  "status": {
    "type": "pausing",
    "paused_reason": {
      "type": "manual",
      "paused_by": { "type": "api_actor", "api_key_id": "server" },
      "paused_at": "2026-11-30T19:47:31.371070Z"
    }
  }
}
```

The value `pausing` means the pause is still in progress. `paused_reason` records the `manual` type, who paused the agent, and when. She retrieves the agent again until `status.type` reads `paused`, which usually happens within 30 seconds, and reports the result then.